**Lookup table: will the Anthropic Go SDK try this Claude API call again?**

The answer depends on the failure and on the kind of method. The middle column covers most methods, such as `client.Messages.New()`. The right column covers the create methods with narrower rules, such as `client.Beta.Agents.New()`, where a repeat could produce a duplicate resource.

| Failure | Most methods | Narrower create methods |
| --- | --- | --- |
| Cannot connect, request never sent | Retried | Retried |
| Connection drops or times out after sending | Retried | Returned |
| 408 Request Timeout | Retried | Returned |
| 409 Conflict | Retried | Returned |
| 429 Too Many Requests | Retried | Retried |
| 5xx server error | Retried | Returned |

For the middle column, the `x-should-retry` response header outranks the status: `true` asks for another attempt and `false` prevents one. In the right column, `x-should-retry: true` does not turn a "Returned" row into a retry. After a server error or a dropped connection there, check whether the resource exists before calling again. The gap between attempts follows `retry-after`, with a short exponential backoff as the fallback.

When behavior seems to disagree with the table, look at the response. A non-success status reaches Go code as `*anthropic.Error`, which bundles the `StatusCode`, the `*http.Request`, the `*http.Response` and the error body's JSON, the last presented much like other SDK response objects. Two methods print the serialized exchange:

```go
var apierr *anthropic.Error
if errors.As(err, &apierr) {
	println(string(apierr.DumpRequest(true)))
	println(string(apierr.DumpResponse(true)))
}
```